**The bitter lesson applied to security operations**

AI research has a concept called "the bitter lesson." It is the observation that encoding human-specific reasoning into models consistently underperforms compared to giving models general capabilities and letting them find their own approaches. Jackie Bow, technical lead for Anthropic's Detection Platform Engineering team, and her colleagues have been thinking about what the idea means for detection and response, the work of spotting threats and handling potential breaches.

The question arose in practice while the team built CLUE (Claude Looks Up Evidence), a platform in which Claude investigates security alerts using tools connected to Anthropic's internal systems. According to Bow, the team debated early in development how much to constrain Claude's investigation paths. She describes one side of that debate: "The SOAR-era instinct said: build playbooks, define every step, make the process deterministic."

What the team observed pointed the other way. Bow says that when Claude was given latitude to explore, meaning access to tools and a goal in place of a rigid sequence, it often took investigation paths the team wouldn't have prescribed. Some of those paths surfaced context the team would have missed.

Bow states the version of the lesson that she draws for security operations in two sentences: "We spent years building systems that encoded how humans investigate. The next generation of tools should give models the capability to investigate and let them find better approaches than we would have prescribed."